Test failures at a mobile game studio have crept up for days, yet the build engineer's spike alarm has stayed silent. No single hourly reading was extreme enough to trip it.

Claude Academy's AI-native SDLC playbook handles this by adding the Western Electric rules, from a 1956 quality control handbook, to the deterministic script that watches the metric and invokes Claude. The rules catch a slow drift that may never cross 3σ, which is three standard deviations above the mean. They flag four of the last five readings above 1σ, or eight readings in a row above the mean. The playbook's example config, bands.yaml, names them in one line:

```yaml
rules: western_electric
```

In the response tiers, a drift rule counts as 2σ. The script therefore invokes Claude read-only to diagnose the creep, with none of the actions allowed at 3σ.